# Test plan: fixtures for a Safety Case intake service

An intake service for Enterprise Frontier Safeguards (beta) reads the JSON Safety Case files that Anthropic writes to your Case bucket when it asks your team to investigate messages. One ordinary sample file exercises few of the format's branches. The fixtures below cover the rest.

**Status and enforcement**

1. Open case, `"status": { "type": "open" }`. No `reason` key exists, because `status.reason` appears only in closed files.
2. Closed case with `status.reason` set to `null`. Anthropic gave no reason, and the service must not read `type` from it.
3. `enforcement_action` holding an object. Its `type` names an action that Anthropic took before sending the case. Expect an alert for any value other than `null`.

**Transcript entries**

4. An entry with no `user_profile_id`. Expect success, since Anthropic can leave the key out even if you sent a user profile. The message is still identified by `item_id`, the Messages API response's `id`.
5. `object_key` set to `null`, meaning that Anthropic kept no copy. Expect no fetch.
6. A well-formed `object_key` whose object is absent from the bucket. Expect the case to be processed anyway.
7. `"workspace_id": null` with a key under `transcripts/flagged/default/`. Other keys use the workspace's UUID as the folder, so a service that builds paths from the `wrkspc_` ID should fail this group.
8. `derived_data_object_keys` once empty and once listing the keys of extra files.

**Future growth**

9. An unknown top-level field, which a later `schema_version` can add. Expect it to be tolerated.
10. A `policy_categories` value that the service has no route for, rather than a known one such as `cyber` or `bio`. Expect routing to the default queue.
11. An unfamiliar `status.reason.type`. Anthropic can add values, so expect the case to be recorded as closed without an error.